# Release checklist for a prompt-shrinking change on the Claude API

Use this list before shipping a change that reduces what Claude reads in order to shorten response time.

**1. The rollout falls on a conversation boundary.** Reducing input means editing `system` or `tools`. Apply the new version when a conversation starts, and let conversations already in progress finish on the version they began with. A change to the tools, or an edit to anything already sent, can restart the prompt cache.

**2. Audited text has been timed.** The `claude-api` skill has a `prompt-audit` subcommand for instructions, skills and tool descriptions that were written for older models. Its output is not always shorter: where a tool was described too thinly, the audit can expand the description. Measure the resulting diff the same way as any other latency change.

**3. Context clears are large and recall is tested.** Context editing removes older content from a long conversation on the server side. Every clear restarts the cache from the point of the clear, so confirm that each one removes enough material to pay for that restart. Then confirm on an eval, a test set built from the application's tasks, that the model still recalls what it needs from earlier turns.

**4. Accompanying settings went through the eval too.** Caching, streaming and thinking display are request and display settings. Their aim is to shorten the wait, or the portion of the wait that anyone sees, while leaving the model's abilities alone. That aim does not excuse them from testing, because no kind of latency lever on the Claude API is exempt from the eval. Caching work that moves static content ahead of varying content, for example, alters the prompt itself.